Some Claude Messages API turns give no basis for deciding whether a low cache read count came from a changed request. One is a turn that named no real previous message. Another is a turn whose comparison had not finished, which appears as `{"cache_miss_reason": null}` and is handled by looking at the following turn. The last group is turns where no comparison was produced, marked with the `type` `previous_message_not_found` or `unavailable`. Pairing `usage.cache_read_input_tokens` with the cache diagnostics result is valid only outside these cases, on turns that passed a real `previous_message_id`.